**A job queue that holds one command for a car wash till**

Each till in a car wash chain polls a queue, performs a single mouse or keyboard command, and reports back before the server contacts Claude again. The developer has been handling multi-step replies by running the first command and discarding the others.

Claude's computer use toolset, `computer_toolset_20260801`, often sends several calls in one turn, which is known as a batch action. For a loop limited to one action per round trip, the Claude API offers a request setting: inside `tool_choice`, set `disable_parallel_tool_use` to `true`. Every turn then contains at most one `tool_use` block for a member tool such as `left_click` or `type`, which matches what the queue can hold. The setting belongs in `tool_choice`, not on the toolset entry, whose only parameters are `type`, `configs`, `cache_control` and `allowed_callers`.